Launching a separate sandbox for every session, rather than running tools in process, means your own code decides what happens to claimed work. In self-hosted Claude Managed Agents (beta), that design calls for the work poller: Python's `work.poller()`, TypeScript's `new WorkPoller()` or Go's `environments.NewWorkPoller()`. A different need arises once claiming is done and a single session's tool calls are all that remain. Supply the session ID and a tool list to the tool runner, named `client.beta.sessions.events.tool_runner()` in Python, `client.beta.sessions.events.toolRunner()` in TypeScript and `client.Beta.Sessions.Events.NewToolRunner()` in Go.